**How do I switch thinking off on Claude Sonnet 5.5, Claude Haiku 5.5 and Claude Opus 5? Same value everywhere?**

No, the value depends on the model. Thinking is the reasoning Claude does before it answers, and the `thinking` request parameter on the Claude API controls it. Claude Sonnet 5.5 uses the `between_tools` type:

```json
"thinking": {"type": "between_tools"}
```

Claude Haiku 5.5 and Claude Opus 5 use the `disabled` type:

```json
"thinking": {"type": "disabled"}
```

One condition is shared by all three models: thinking can be turned off only when the effort level, set through `output_config.effort`, is `high` or lower. If your code switches between these models, choose the thinking type per model and keep effort at or below `high`.